A permissions audit job built on Anthropic's Admin API might list each group's roles, show a role's label, and record which group a member belongs to. On the latest API version it should read `role_ids` from RBAC (role-based access control) groups, `display_name` from RBAC roles, and `rbac_group_id` from group members and from the response to removing one. The older fields `roles`, `name`, and `group_id` were dropped from those responses in Claude API version `2026-10-21`.